The upload check for a plugin package in Claude for Government covers packaging and does not examine skill content. A package that is accepted on the **Plugins** card has therefore not had its skills reviewed by the upload. Tenant administrators and organization owners should read each skill before adding it, and that advice holds both for a skill bundled in a plugin and for a skill uploaded on its own.